In a line like "Cooked for 1m 6s · done 6:05 PM", which Claude Code prints once a response ends, the "6:05 PM" after "done" is the moment the turn finished. If that clock uses a format or a time zone you don't want, the setting that shows or hides the message (`showTurnDuration`, on by default) is not the one to change. The clock's format comes from the `timeFormat` setting, and its zone comes from the `timeZone` setting.